`year-end-1099.md` is a reference example for the tax-season-organizer skill in Anthropic's Small Business plugin, kept in the GitHub repository anthropics/knowledge-work-plugins at `small-business/skills/tax-season-organizer/reference/examples/year-end-1099.md`. Titled "Worked Example: Year-End 1099 Prep," it uses sample data rather than real records. Its scenario centers on Marcus, a made-up owner of a digital marketing agency, who asks Claude to work out which of his contractors need a 1099 tax form for tax year 2024.